November 13, 2026 is the cutoff date for skills created with Claude in an Enterprise organization. One that was saved earlier than that date falls outside the organization's scan and stays usable as it is. When its next version arrives, Claude checks that version for signs of misuse. The check in question is skill and plugin security scanning, available on the Claude Enterprise plan.